**Q: Our attorney has decided we won't comment on a proposed rule. How do I record that in the regulatory-legal plugin from claude-for-legal?**

Use the `comments` skill with the `--decide` argument and the tracker ID of the proposed rule, then supply the decision and a brief rationale:

```
/regulatory-legal:comments --decide CMT-001
Decision: [filing / not-filing / waived]
Rationale: "[brief — e.g., 'Rule doesn't apply to our model' or 'Filing comment on Section 3']"
```

There are three possible decisions: filing, not-filing and waived. In your case it is not-filing, with a short reason such as "Rule doesn't apply to our model". Logging it updates the plugin's comment tracker. Replace `CMT-001` with the ID shown for your rule in the tracker view.